**A 200 on a confirmation doesn't prove a Managed Agents call is open**

Sending a `user.tool_confirmation` in Claude Managed Agents returns 200 even when the custom tool call is closed, so the status code can't tell your application whether to execute the tool. A client serving real users needs a different signal, one that a closed call never produces. That signal may be held until earlier calls in the same turn are dealt with, which means those should be answered right away. Run the approved tool only after it appears: the server's echo of your `allow` on the stream.